**Belt and braces: should I pair every Claude Tag Bundle credential with an allow entry for the same requests?**

Don't. In an Anthropic-hosted environment, a matching credential already lets a request through Agent Proxy when no block entry matches at the deciding level, and the extra allow entry adds risk. A request that an allow entry lets through usually still gets a matching credential, even one from a wider level than the entry. In some channels, though, it can go out without it. Channels with channel-only access are an example: they can't use credentials from their workspace or any wider level.

Leave allow entries off requests that a credential already matches. Both are managed in Bundles; the Claude Tag API is in beta for Claude Enterprise organizations only.